Many features of the Zoom Video SDK for Windows map to one helper class each, per the class list of the partner-built Zoom plugin (anthropics/knowledge-work-plugins). Annotations use `IZoomVideoSDKAnnotationHelper` and the whiteboard uses `IZoomVideoSDKWhiteboardHelper`. Dialing out to a phone goes through `IZoomVideoSDKPhoneHelper`, cloud recording through `IZoomVideoSDKRecordingHelper`, and the command channel through `IZoomVideoSDKCmdChannel`. Chat belongs to `IZoomVideoSDKChatHelper` and screen sharing to `IZoomVideoSDKShareHelper`. Camera and video controls are on `IZoomVideoSDKVideoHelper`, with audio controls on `IZoomVideoSDKAudioHelper`.